Anthropic's recommended export prompt is the first step in importing memory into Claude. The person gives it to their current AI service, which is asked to list every stored memory and any context learned from past conversations in a single code block. Each entry follows the format `[date saved, if available] - memory content`. The prompt tells the service to preserve the person's words verbatim where possible, not to summarize, group, or omit entries, and to confirm afterward whether the set is complete or any remain.